Two data handling statuses govern Claude Managed Agents, which is in beta: no HIPAA eligibility, and no eligibility for zero data retention (ZDR) unless Managed Agents is self-hosted under Legacy ZDR. A developer checking which API calls fall under these statuses has three paths to look for. The applicable endpoints are the ones for agents, sessions and environments: `/v1/agents`, `/v1/sessions` and `/v1/environments`.